**Sessions won't start and reinstalling Claude changes nothing**

When sessions fail to start on a Linux device and the app says to reinstall Claude, look at mount options before following that advice. A file system mounted with `noexec` produces this failure in an offline install of Claude Desktop on third-party (3P), and a reinstall leaves it in place. The folder to check is `~/.config/Claude-3p`: the file system that holds it has to let programs run from there.